A developer running an agent on one of Claude's latest models may see three file reads arrive together, a batch of exploratory searches fire at the same moment, or several bash commands start side by side and strain the machine. All three come from one behavior: parallel tool calling. No prompt is required to trigger it, because these models parallelize tool calls that are independent of each other on their own. Reading files together speeds up context building, while concurrent bash commands can become a system performance bottleneck.